**The `flagged_messages:read` OAuth scope**

`flagged_messages:read` is the OAuth scope that a Claude Console organization uses to call `GET /v1/compliance/review/items/{item_id}`, the beta Compliance API endpoint of the Claude API that returns a message Anthropic flagged for review. The scope is one of two requirements. The user or service account that the OAuth token belongs to must also hold the Admin role.